During a design review for a subtitle-cleanup tool, two engineers disagree about which settings shape the assistant's decision-making and which shape the workspace where files get edited. One of them has been treating it all as a single pile of configuration.

Claude Managed Agents splits it into two paths. The Agent config (model, system prompt, tools, MCP servers, skills, created at `/v1/agents`) feeds Anthropic's orchestration layer. The agent loop, meaning Claude plus its tool calls, runs on that layer. The Environment, created at `/v1/environments`, is a template used to provision the Container, an isolated compute instance that serves as the tool execution workspace. The two paths meet when the orchestration layer sends tool calls to the Container.

For the subtitle tool, editing-style instructions belong on the Agent, and the configuration for provisioning the workspace belongs on the Environment. A session references both.